# What each certificate option asks of a tunnel deployment

The proxy in a Claude Enterprise MCP tunnel stack (`mcp-proxy`) needs a server certificate from a certificate authority (CA) that the tunnel trusts. Three options supply it, and each brings its own duties during and after a Kubernetes deployment.

**Setup token.** The stack's setup component creates the CA and certificate and registers the CA using an Owner's token, through the tunnel certificate API, which is in beta. The token is needed only for setup. While it is neither revoked nor expired, anyone holding it can add a CA to the tunnel or revoke one, so an Owner should revoke it under **Setup tokens** on the tunnel's page in claude.ai right after setup passes. The `mcp-tunnel` Secret must be preserved, as it stores the CA key used for renewing the server certificate.

**Your own CA.** You create the CA and supply it in `tunnel-ca`, which stays for as long as `values.yaml` names it; `mcp-tunnel` stays too. On Argo CD, where values go under `helm.valuesObject` in the `source` block, this option involves two syncs. Reused values with `setup.skip: true` are switched to `false` for the first, and `setup.skip: true` is set for the second. Skipping that change lets later setup runs give live pods a certificate that the tunnel rejects as untrusted.

**Your own server certificate.** You issue and renew the certificate and store it in `tunnel-tls`, which is likewise kept while `values.yaml` names it. Only this option works with `kubectl apply` or Kustomize:

```bash
kubectl apply -f rendered.yaml
kubectl -n mcp-tunnel rollout status deployment/mcp-tunnel
```

Here `rendered.yaml` is the chart's `helm template` output. Under all three options, `tunnel-connect` is never deleted.